# Five Ways the Claude Office Add-in Can Reach Claude

The setup wizard in Anthropic's `claude-for-msft-365-install` plugin offers five connection paths for pointing the Claude Office add-in at an organization's own cloud. They differ in what must be provisioned and which keys go into the add-in's manifest.

| Path | Add-in calls | Provisioning | Manifest keys |
|---|---|---|---|
| `gateway` | Your LLM gateway | None | `gateway_url`, plus `gateway_api_format` if not `/v1/messages` |
| `vertex` | Google Vertex AI, directly | Google OAuth client | `gcp_project_id`, `gcp_region`, `google_client_id`, `google_client_secret` |
| `bedrock` | AWS Bedrock, directly | IAM OIDC provider and role | `aws_role_arn`, `aws_region` |
| `foundry` | Azure AI Foundry, directly | Foundry resource and API key | `azure_resource_name`, `azure_api_key` |
| `foundry` (keyless) | Azure AI Foundry, per-user Entra sign-in | Foundry resource and your Entra app | `azure_resource_name`, `entra_sso=1`, `graph_client_id`, `entra_scope=https://cognitiveservices.azure.com/.default`, `gateway_auth_source=entra` |

The `gateway` path is the only one with nothing to provision. Its second key is needed only when the gateway does not speak `/v1/messages`.

On the `vertex` path, the value of `gcp_region` has to be a region with Claude model quota, which is typically `us-east5`.

The two Foundry rows share `azure_resource_name` but authenticate differently. The first carries an API key in the manifest. The keyless variant has each user sign in through Entra, using the organization's own Entra app.

One key is required beyond what the Bedrock row lists. Bedrock needs `entra_sso=1`, and so does per-user config, meaning a bootstrap endpoint or extension attributes. In those flows the add-in acquires the user's Entra ID token to authenticate.